The roadmap-update skill in Anthropic's product-management plugin favors reliable delivery over ambition. In its words, it is "Better to commit to fewer things and deliver reliably than to overcommit and disappoint". In line with that view, the skill directs Claude to flag capacity issues early, and when a roadmap holds more work than the team can handle, Claude is to say so.